**Webflow and Webflow MCP**

Webflow is a visual platform for building and running professional websites, according to its listing on the Claude marketplace. The same listing describes Webflow MCP as the connection that links Claude directly to Webflow. Through it, Claude acts as an agent on the user's own Webflow site, with abilities that the listing groups under design, content management, motion and traffic analysis.